Anthropic can better understand usage patterns when software built on its legacy Usage and Cost API says what it is. A developer writing such an integration for Claude Console organizations supplies three details: the app name, a version after a slash, and a URL in parentheses.

```text
User-Agent: YourApp/1.0.0 (https://yourapp.com)
```

As the example shows, those details travel with the Claude Platform request in the `User-Agent` header.